To tell Terraform which Anthropic organization to manage, a user looks up the organization's ID with the `ant` CLI command `ant auth status` and sets it as `organization_id` in the provider block of the Anthropic Terraform provider. Pinning the workspace where the resources live is an optional extra step, done with `workspace_id`. This example sets both, with placeholder values:

```terraform
provider "anthropic" {
  organization_id = "00000000-0000-0000-0000-000000000000"
  workspace_id    = "wrkspc_00000000000000000000000"
}
```